After one shell command, a genealogy app's cleanup assistant goes quiet. Its developer made a single API call, ran what Claude asked for, and printed the output to her own console. Claude never saw it. The bash tool on the Claude API (`bash_20250124`) works as a loop, with one round trip per tool call:

1. Claude returns a `tool_use` block that contains the `command` to run.
2. The application runs that command in its bash session.
3. The application sends the output, stdout and stderr together, to Claude in a `tool_result` block.
4. Claude either asks for another command in the same session or replies with text.

Her code stopped at step 2. The fix is to return the output in a `tool_result` and inspect the next response. Another `tool_use` block sends the program back to step 2, and a text reply gives her the answer to show the user.